**Paging through all remote sessions**

One call to the Compliance API's List remote sessions endpoint (`GET /v1/compliance/apps/sessions/remote`) returns at most `limit` sessions, 100 by default and 500 at maximum, in its `data` array. To read further, a client sends the token from the response back in the `page` query parameter, moving forward only, and stops once the token is null. That token is `next_page`. Since its format can change unannounced, clients should pass it along untouched, without decoding it or keeping it for long-term use.